The Lusha plugin for Claude offers lead scoring and ICP fit, where ICP stands for ideal customer profile. It ranks contacts and companies against three things: the user's ICP, the user's sales history and live signals. Each score comes with the reasoning behind it. Lusha's Claude marketplace listing says this lets users qualify inbound leads in seconds.